**Questions and answers about the CrowdStrike Falcon Foundry plugin**

*How many skills does the plugin contain, and how far do they reach?*
The CrowdStrike Falcon Foundry plugin, a Claude plugin for developing apps on the CrowdStrike Falcon platform, has ten specialized skills. Its listing says that they cover the full app lifecycle from scaffolding through deployment and end-to-end testing.

*What examples come with the skills?*
Each skill carries reference implementations taken from CrowdStrike's open-source sample apps.

*Does the process stop once code is written?*
No. As the listing describes it, Claude splits the described app into capabilities, scaffolds each with the Foundry CLI and hands implementation to the appropriate skill. It then validates the manifest and deploys to the Falcon console.

*What help exists when a deployment fails?*
Systematic troubleshooting for deploy and manifest errors is one of the plugin's cross-cutting concerns.

*Which security topics are addressed?*
The plugin's security patterns deal with OAuth scope hardening and with input validation.

*Can a serverless function call Falcon platform APIs?*
The plugin covers the correct patterns for making those calls with CrowdStrike's gofalcon and FalconPy SDKs.

*What happens to an API spec written in Swagger 2.0?*
It is converted to OpenAPI 3.0 automatically with `npx swagger2openapi`. That conversion depends on Node.js and involves a network call to the npm registry.